**Q: We have migration files in several corners of our codebase, though not everywhere. I think "migrations are append-only" belongs in a path-scoped rule instead of a nested CLAUDE.md. Would Anthropic agree?**

A: It would. Anthropic's June 2026 guidance on Claude Code uses that very constraint, "migrations are append-only," as a file-specific instruction that fits best as a path-scoped rule. That is a markdown file in `.claude/rules/` with `paths:` frontmatter controlling when it loads.

Anthropic advises choosing a path-scoped rule over a nested CLAUDE.md, meaning one placed in a subdirectory, when the instruction concerns a cross-cutting concern or a file that appears in multiple (but not all) corners of the codebase. Your migrations match that description.